When a trial has more than one primary endpoint, every one of them needs its own stated hypotheses, together with a specified adjustment for multiplicity. Key secondary endpoints get stated hypotheses only where formal testing is planned, and the protocol then says whether those tests depend on a significant primary result. Both rules are part of Section 9.1, Statistical Hypotheses, as directed by the clinical-trial-protocol skill in Anthropic's GitHub repository anthropics/healthcare.